"See details," located under Updates available on the "Manage apps & device" screen of the Google Play Store app, leads to the "Update" button next to Claude for Android. Tapping "See details" is the fourth step of a manual update of the app. The fifth and last step is tapping "Update" beside the Claude for Android entry.